The Candid connector gives Claude two kinds of content that are refreshed differently. Organization data on nonprofits and foundations is updated regularly from IRS filings, official registrations, and direct input. Candid's knowledge base and its news feed are updated continuously. The connector is currently in beta with core functionality available, and all paid Claude plan users can use it.